**System prompt changes belong in new conversations**

The system prompt for Claude Opus 5.6 should be changed only when a conversation begins. Rewriting it after the conversation is underway can fail the Claude API's prefix check, and the request then returns a 400 error. A conversation that is already running can still receive fresh instructions: leave its system prompt as it was and add the instructions in a new message. The revised system prompt applies to conversations that start afterward.